A cloud environment in Claude Managed Agents, meaning a configuration template whose containers run in Anthropic's infrastructure, divides the work between two parties. The developer supplies the configuration, such as the network policy. Anthropic handles three operational jobs for the containers started from it: scaling, container lifecycle and work orchestration. This division describes containers in Anthropic's infrastructure. With a self-hosted environment, tools execute in a container that the developer controls.